Marcus leads a platform team and wants his team's tag at the front of every sandbox name so that listings are easier to scan. After he lengthens the prefix, creation starts failing with `name exceeds maximum length (N > 19)`.

An NVIDIA OpenShell sandbox name is at most 19 characters, drawn from `[a-z0-9-]`. In the `openshell/` demo of anthropics/claude-quickstarts, the script `on-work.sh` already spends all of them: the four-character prefix `shs-` plus the last 15 characters of the Managed Agents session ID. Any longer prefix pushes the name over the limit, and `sandbox create` rejects it.

Marcus has to take fewer characters of the session ID to make room for his prefix, so that the total stays within 19. The full identifier is still available, because `on-work.sh` keeps the whole session ID in the sandbox's `session` label.